**Why Maven and Gradle lose network access behind the egress gateway**

If an agent runs Maven or Gradle in a self-hosted Claude Managed Agents sandbox with the egress gateway turned on, the tool can't reach any host. All internet traffic from the sandbox must pass through that gateway, a proxy named `cma-egress`, and a program has to honor the sandbox's proxy variables to locate it. These Java tools skip them, and any other program that does likewise has the same result. The variables in question are `HTTPS_PROXY` and its related ones.